**`OpenTelemetryContentMode.CONTENT` on an Anthropic Java client**

`OpenTelemetryContentMode.CONTENT` is the value passed to `contentMode(...)` to select the `CONTENT` tracing content mode in the Anthropic Java SDK. It is set inside the nested `traces` options, while the client's own tracer provider is set one level up with `tracerProvider(...)`. Both layers start from `envOptions`, which `OpenTelemetryOptions.fromEnv()` supplies.

```java
var envOptions = OpenTelemetryOptions.fromEnv();
var client = AnthropicOkHttpClient.builder()
    .fromEnv()
    .openTelemetry(envOptions.toBuilder()
        .tracerProvider(tracerProvider)
        .traces(envOptions.traces().toBuilder()
            .contentMode(OpenTelemetryContentMode.CONTENT)
            .build())
        .build())
    .build();
```